**Growth Outlook and Industry Overview charts compared**

In Anthropic's anthropics/financial-services repository, the equity-research plugin's initiating-coverage skill supplies a report template (report-template.md) that lists the charts for each part of an initiation report. Two of those parts, Growth Outlook and Industry Overview, differ in length and chart count but overlap on one chart.

| | Growth Outlook | Industry Overview |
|---|---|---|
| Pages | 18-20 | 25-30 |
| Number of charts | Four | Six |
| Market share | Evolution (line chart) | Pie chart, plus evolution over time (line chart) |
| Revenue or market size | Revenue bridge showing drivers (waterfall) | Market size evolution (area chart with CAGR) and TAM segmentation |
| Remaining charts | Product roadmap (timeline); geographic expansion (map with timeline) | Competitive landscape map (2×2); industry trend charts |

CAGR stands for compound annual growth rate, and TAM for total addressable market.

A line chart of market share evolution is listed in both parts. Time-based plans, namely the product roadmap and the geographic expansion map, appear only in Growth Outlook. The 2×2 competitive landscape map and the pie chart belong only to Industry Overview. For TAM segmentation and the industry trend charts, the template names no particular chart type.

Between them, the two parts use waterfall, line, timeline, map, area, 2×2 and pie formats, which fits the template's guideline asking for a mix of chart types for visual interest. The other style rules apply to both alike: charts should use their space efficiently for high information density, carry annotations that highlight key insights, and sit embedded in the text, never on standalone pages. Tables may include sparklines, small inline trend lines, where appropriate.